Stacking a second skill on the same line as a local review doesn't work in Claude Code. Someone who types `/code-review /fix-issue 123` gets a review whose target text is `/fix-issue 123`, and the `/fix-issue` skill isn't loaded. The reason is how `/code-review` parses its line when `ultra` is absent: once the effort level and any flags are read, all remaining text becomes the review target, including text that begins with a command name. The `ultra` argument, which selects the cloud review, reads that text differently.